# Four things that can go wrong in a Daily brief run, compared

According to its README, most of the design of the Daily brief quickstart (anthropics/claude-quickstarts, built on Claude Managed Agents) concerns failing well when nobody is watching. The table pairs each risk with the mechanism that addresses it. A bookmark marks where a source was last read, and the ledger lists what was already reported.

| Risk | Mechanism |
|---|---|
| A run is late or skipped | Every source has a bookmark, so nothing is lost. The run steps in `agents/daily-brief/agent.md` tell the agent to start reading ten minutes before it. |
| A source cannot be read | The source keeps its bookmark and is named in the brief as unreadable. It is never presented as a quiet day. |
| Yesterday's items come back | The ledger stops the repetition. |
| The post does not go through | The agent is told to read Slack's response body for `"ok": true` and a `ts` before counting the brief as posted. Bookmarks, ledger lines and `runs/<date>.md` are written only afterward. |

The same run steps also tell the agent to look for today's edition before it posts.

A user can see how a run went before trusting the schedule, which setup leaves paused. Running `scripts/run.sh` starts a run at once, waits for it, and prints the agent's last message, any source it could not read, and the run record it wrote. When a run looks right, this command turns the schedule on, using the ID that setup printed:

```bash
ant beta:deployments unpause --deployment-id <the depl_ id setup printed>
```